# Design note: status codes and categories in Claude Code errors

Claude Code gets its model responses by calling the Claude API, so most of its runtime errors map to an underlying API error code. Two references divide the work. The Claude Platform error reference defines the raw HTTP status codes, and the Claude Code error reference explains what a message means inside Claude Code and how to recover. The second one is looked up by message text, which suits the many messages that show no code.

Usage limits illustrate this. `Request rejected (429)` shows a number, while `Server is temporarily limiting requests`, `Credit balance is too low`, `Usage credits required for 1M context`, `You've hit your weekly limit` and `This request exceeds your group's budget` share its category and show none.

Server errors is likewise broader than messages with a status code. It takes in interrupted responses such as `Connection lost mid-response`, `Response stalled mid-stream`, `Part of the response never arrived` and `The response stream was malformed`. Even `Your computer went to sleep mid-response` is filed there. Failures of auto mode's safety check, which evaluates an action before it runs, are server errors too. Examples are `Auto mode could not evaluate this action and is blocking it for safety` and `Not run · auto mode's check had no usable answer`.

An `API Error:` prefix does not settle the category either. `API Error: Stream idle timeout - no chunks received` relates to the streaming idle watchdogs, and the right topic depends on the deployment: behind a Claude apps gateway, the message relates to long thinking that ends in proxy timeouts.